To tie an Enterprise Frontier Safeguards workspace to one particular customer, a company on Claude Platform passes that customer's user profile ID when it creates the workspace with the Admin API. A Go or C# developer sets `UserProfileID`, a PHP developer sets `userProfileID`, and a Java developer sets `userProfileId`, ending in a lowercase "d". Each of these is an SDK spelling of one Admin API field, `user_profile_id`, and setting it is what establishes the link between workspace and customer.